`"omitted"`, as the `display` value in the Claude Messages API `thinking` object, keeps thinking text out of a stream, and the answer starts sooner as a result. It needs no beta header. The gain is in timing only, because `display` doesn't alter what Claude generates or what is billed. It can't be combined with type `"disabled"` or `"between_tools"`, which returns a 400 error.

```json
{"type": "adaptive", "display": "omitted"}
```